Runway Agent, the Claude-powered agent in the Runway Creative platform, can create content from a brief. According to Runway's Claude Marketplace listing, the user describes a product and its audience, and the agent finds the angle. It then builds ads, product videos and social posts, which the listing says are sized for every placement.